**Asked by a product manager scoping an integration**

*Before I write tickets: what does Anthropic give us for putting Claude-branded buttons in our app, and what are they for?*

An application that uses Claude Platform OAuth, which is in beta, can show a Claude button for two purposes. One is signing in with Claude. The other is Linked billing, where the button leads to your back end's route that starts the approval.

Your team doesn't have to design either one. Anthropic specifies the words, HTML, CSS, colors, sizes and logo for both, and the two share one design. When you plan dates, remember that Claude Platform OAuth is prerelease software: endpoints, parameters and behavior can change during the beta, and it might not be suitable for production use.